An entity manager is pulling party names, registered agent details and contract system exports into a review spreadsheet. Much of that text was written by the other side, and she asks what stops a crafted entry from running as a formula.

The tabular-review skill in the corporate-legal plugin of Anthropic's claude-for-legal repository treats counterparty-sourced text (contract quotes, party names, registered agent data, CLM exports) as attacker-controlled. Before writing any cell in Excel, Google Sheets or CSV output, Claude must neutralize formula injection by prefixing a single quote. A cell written as `'=SUM(A1:A10)` displays `=SUM(A1:A10)` as text and is not executed. The rule covers every cell containing text from a document, a tool result or a user paste. Column headers that Claude controls and computed values it produces count as safe.